# Troubleshooting Claude Code: something seems to be missing after an update

Several deliberate changes in Claude Code 2.1.84 and 2.1.85, both released March 26, 2026, removed items from view. Check these causes before reporting a bug.

**Symptom: `/voice`, `/mobile`, `/chrome` or `/upgrade` does not appear among the slash commands.**
Version 2.1.84 began hiding slash commands that are unavailable for the current auth setup, where earlier versions had shown them. Those four are examples of affected commands. Check how the session is authenticated.

**Symptom: a plugin cannot be found in the marketplace, or cannot be installed or enabled.**
An organization policy may block it. Version 2.1.85 hid plugins blocked through `managed-settings.json` from marketplace views and stopped them from being installed or enabled. The policy belongs to the organization, so the administrator who maintains it is the person to ask.

**Symptom: `#123` is no longer clickable.**
Version 2.1.84 ended auto-linking for bare issue and pull request numbers. A reference becomes a clickable link only when it has the form `owner/repo#123`. Ask Claude to write references in that full form.

**Symptom: an MCP server that used to appear twice now appears once.**
MCP (Model Context Protocol) servers can be configured locally and also through claude.ai connectors. Version 2.1.84 deduplicated servers configured in both places, and the local config wins. If the server behaves according to settings you did not expect, inspect the local definition first.

To confirm that these explanations apply, run:

```bash
claude --version
```

The plugin behavior requires 2.1.85, and the other three arrived in 2.1.84.